**`OTEL_LOG_RAW_API_BODIES=file:<dir>`** is a Claude Code telemetry setting whose output was improved in version 2.1.274. The output gained a new file, `index.jsonl`, and events gained two attributes, `request_body_id` and `message.id`. Together they link each response to its request file and to its message in the transcript.

```bash
OTEL_LOG_RAW_API_BODIES=file:<dir>
```